**The `kubernetes` Vault login method**

`kubernetes` is a HashiCorp Vault login method under `secret_store` for self-hosted Claude Managed Agents. The server logs in with its pod's service account token.

```yaml
  kubernetes: { role: cma-server }
```

Use it only on a Kubernetes install of your own in which the server pod has such a token. The server Helm chart gives the server's pods no service account token, so the method doesn't work with the chart. Bind the Vault Kubernetes role to the namespace and service account of the server, not to `cma`, the sandboxes' namespace.